Rahul has a Kubernetes manifest open and no idea what numbers to put in it. His fintech team wants Claude Code cloud sessions to execute inside its own cluster, which is what a self-hosted environment provides (in public beta on Team and Enterprise plans). Each runner container in his plan will serve one session.

The suggested starting values for one session go in the container spec's `resources` block:

```yaml
resources:
  requests:
    cpu: "2"
    memory: 4Gi
  limits:
    cpu: "4"
    memory: 4Gi
```

Memory request and limit match at 4Gi so that the scheduler accounts for the container's full memory. The CPU limit is higher than the request so the session can burst during builds. These values are a starting point, not a requirement, so Rahul can raise them after measuring a representative build of his repository.